Moving from one web search tool version to another in the beta Messages API of Claude Platform means changing the `type` string in the definition sent to POST `/v1/messages`. The available choices are `web_search_20260318`, `web_search_20260209` and `web_search_20250305`. Whichever of the three is selected, the definition's name carries no date and is always `name: "web_search"`.

```json
{"type": "web_search_20260318", "name": "web_search"}
```